**Q: Why do some invariant violations in `validate-plugins` only warn, and how do I make warnings fail the build?**

The `validate-plugins` action in anthropics/claude-plugins-community has an input, `warn-invariants`, that lists the invariant codes treated as WARN instead of ERROR. Invariants are the fixed policy rules checked in step 11. The default is `"I1 I3 I5 I8"`, which covers alphabetical sorting, description bounds, the SHA pin and vendored paths.

To be stricter, set `fail-on-warnings`, which defaults to `false`. It treats warnings as failures in step 11, step 20 (the marketplace schema check) and step 40 (validation of changed in-repo plugin folders).

```yaml
        with:
          fail-on-warnings: "true"
```